Staff at accounting firms keep starting a bookkeeping assistant's billing setup while signed in to their personal Claude accounts. The developer tries steering them by adding the OpenID Connect parameters `prompt=select_account` and `login_hint`, and nothing changes. That result is expected with Linked billing, the beta Claude Platform OAuth feature that lets a customer's organization pay for an app's usage. The app has no control over which account the approval page uses, and neither parameter alters it. The switch is in the person's hands: the page shows the account that is signed in and lets them change to another, such as their work account. It may also ask someone already signed in to sign in again. The developer can drop both parameters and tell users to check the displayed account.